**GitHub Enterprise Server behind a firewall with Claude Code**

GitHub Enterprise Server (GHES), when self-hosted behind a firewall, has to admit Anthropic's outbound IP addresses so that Anthropic infrastructure can reach the GHES host. That access is used to clone repositories and post review comments. Running Claude Code sessions in a self-hosted environment doesn't remove the requirement: Code Review and hosted pre-session flows, such as the repository picker, still connect from Anthropic's side, so the addresses stay on the allowlist.